**I'm writing a runbook for whoever administers our organization with Anthropic's `ant` CLI. What goes in the setup step, and what should I warn them about?**

Put these commands in, in this order. The reader needs the admin role and the latest version of `ant`.

```bash
ant profile list
unset ANTHROPIC_API_KEY
ant auth login --profile admin --admin
export ANTHROPIC_AUTH_TOKEN=$(ant auth print-credentials \
  --profile admin --access-token)
```

Two warnings belong next to them. First, the commands change environment variables, so they should run in a shell kept for administration. Second, the sign-in makes `admin` the CLI's active profile (the one used by commands that name no profile), and other shells use it too. That's why `ant profile list` comes first: an asterisk marks the currently active profile, and the reader should note it to switch back later.